A platform lead at a logistics company wants a simple rule for her team's agents: if the code that vets an action breaks, the action should stop.

The Claude Agent SDK has an option for this on hook matchers. Hooks are callbacks that run on agent events, and a matcher selects when they fire. By default, on most events, a failed callback lets the action proceed. Setting `onFailure: "block"` in TypeScript, or `on_failure="block"` in Python, on the matcher blocks it instead. The option requires TypeScript Agent SDK v0.3.317 or later, or Python Agent SDK v0.2.177 or later.

Six events don't always block with it set. `Stop`, `SubagentStop`, `TaskCompleted` and `TeammateIdle` ignore the option. A `PermissionRequest` block counts only if it arrives before the app's `canUseTool` callback answers. On `PostToolUse`, the tool has already run.